**My Agent Skill installs a PyPI package when it runs, and that works on claude.ai. It'll behave the same through the Claude API, right?**

No. Skills run in a code execution environment whose limits depend on the platform:

| Platform | What the environment allows |
|---|---|
| claude.ai | Installing packages from npm and PyPI, and pulling from GitHub repositories |
| Claude API | No network access and no runtime package installation |

A step that installs a package or fetches a GitHub repository while running can work on claude.ai but is not possible on the Claude API. For API use, list the required packages in `SKILL.md`, the Skill's main instruction file, and check the Code execution tool documentation to confirm that they're available.